# Letting Claude build and operate iOS apps in Code

Claude can build an iOS app, launch it in the simulator, and tap and type in it from Code in Claude Desktop on third-party (3P), given a Mac with Xcode and macOS 15 or later. These tools work outside the sandbox: builds execute the project's own scripts, while the simulator uses the Mac's network and can open files in the user's home folder. The limits in `allowedWorkspaceFolders`, `blockReadsOutsideWorkingDirectories`, and `allowedEgressHosts` don't cover them. The tools and the **iOS Simulator** pane are off by default, and an administrator enables them by setting `iosSimulatorEnabled` to `true`.